**Q: Long workflow run died. Timeout, or did it hit some cap? How do I tell?**

**A:** Read `result.error.type` on the run's `workflow_run.status_ended` event. For dynamic workflow runs in Claude Managed Agents (beta), the values are:

- `timeout_error`: the run's lifetime passed.
- `thread_limit_error`: the run went over its thread limit.
- `program_error`: the workflow failed.
- `unknown_error`: the server couldn't continue the run, the run went over one of the server's further limits on a workflow, or the session terminated on an unrecoverable error.

A cap can therefore surface in two ways: the thread limit has its own value, while the server's other workflow limits report as `unknown_error`. New values can appear later. Handle one you don't recognize as a generic failure; `result.type` is still `"error"` in that case.